**Our local MCP server in Claude Desktop on 3P crashes when its two-minute token expires, then restarts with the same dead token. I thought the helper script ran fresh on every restart?**

Not always. Claude Desktop on 3P caches the output of `envHelper`, the script that supplies environment variables to a `stdio` entry in `managedMcpServers`. The integer `envHelperTtlSec` sets the maximum age of that cached result in seconds, defaults to 300, and applies when the server starts or restarts. A server that crashed on an expired token can therefore come back with identical cached values until the time is up. Set the TTL at or below the token's lifetime:

```json
"envHelperTtlSec": 120
```